**Q: My impression is that Pressmaster chose Claude for content mainly because the writing feels more human. Is that what the company says?**

That matches what Pressmaster's leadership has said. Raoul Plickat, CEO and co-founder of the thought leadership startup, explained it this way in Anthropic's case study: "We primarily use Claude for content creation because it consistently produces outputs that feel closer to human reasoning and expression." He went on: "The depth, structure, and nuance make it particularly well-suited for thought leadership and long-form material." At the time of the case study, Pressmaster used Claude Sonnet 4.6 for the bulk of content generation and reasoning, with Claude Opus 4.6 handling heavier reasoning tasks.